**Rate limit of Delete Plugin**

Delete Plugin (`DELETE /v1/organizations/plugins/{plugin_id}`) is limited to 60 requests per minute per organization. The endpoint does not have that allowance to itself. All Plugins API requests that create, change, or delete something share the same 60 requests per minute, so an organization's other write calls reduce how many deletions fit into a given minute. The Plugins API is available only to Claude Enterprise organizations.